Three habits keep tool call rules working as tool labels shift. Scanning the entire `input` catches sensitive content however a tool is labeled. A default verdict covers names the AI security server has never seen. Logging and regularly reviewing received `tool_name` and `tool_info` values tests the rules against real traffic. They are needed because names, argument fields, and tool metadata vary by Claude product, by conversation, and over time: only the fields are fixed by the protocol of Inference hooks, a Claude Enterprise feature.